**My Anthropic Python client already logs everything through middleware. I want to time just one particular call. Do I need to build a second client from scratch for that?**

No. Call `with_middleware()` on the existing client and chain the request onto it. Assuming `logging_middleware` and `timing_middleware` are middleware functions you have defined (each takes the request and `call_next`):

```python
client = Anthropic(middleware=[logging_middleware])

message = client.with_middleware(timing_middleware).messages.create(
    model="claude-opus-5-6",
    max_tokens=1024,
    messages=[{"role": "user", "content": "Hello, Claude"}],
)
```

That request goes through both logging and timing. The original `client` is left unchanged, so any other request you send with it passes through the logging middleware only.